A backend developer's server is notified when a Zoom meeting's live stream begins, but he isn't sure how to turn that notice into an authenticated connection.

The Zoom plugin for Claude, in Anthropic's knowledge-work-plugins repository, shows an example for Zoom RTMS (Realtime Media Streams). The handler checks for `meeting.rtms_started`, reads three values from the payload, connects to the first server URL with the `ws` library and responds with status 200. Once the socket opens, it authenticates with a JSON message.

```javascript
const WebSocket = require('ws');

app.post('/webhook', (req, res) => {
  const { event, payload } = req.body;
  if (event === 'meeting.rtms_started') {
    const { server_urls, stream_id, signature } = payload;
    connectToRTMS(server_urls[0], stream_id, signature);
  }
  res.status(200).send();
});

function connectToRTMS(url, streamId, signature) {
  const ws = new WebSocket(url);
  ws.on('open', () => {
    ws.send(JSON.stringify({
      type: 'auth',
      stream_id: streamId,
      signature: signature
    }));
  });
}
```

The `stream_id` and `signature` that he sends for authentication both come from the webhook payload.